A product designer at a travel startup is sketching an assistant that fills in booking sites on a customer's behalf. She must decide where it pauses for a person, and what customers hear before they switch it on.

The README of the Anthropic Computer Use Demo, from the anthropics/claude-quickstarts repository, addresses both points for computer use, the beta feature that lets Claude control a desktop. As a precaution, it suggests asking a human to confirm decisions that may result in meaningful real-world consequences, as well as any tasks requiring affirmative consent. Its examples are accepting cookies, executing financial transactions and agreeing to terms of service. In her design, the payment step and the terms checkbox would each wait for confirmation. The README also asks developers to inform end users of relevant risks and obtain their consent prior to enabling computer use in their own products.